A beekeeping-supplies shop lets its agent look up seasonal hive advice. The developer assumed that running in a sandbox would fence in those lookups, yet results arrive from all over the web.

In Claude Managed Agents, the environment is the sandbox configuration, and its `networking` setting restricts `web_search` and `web_fetch` only when it is `limited`. In that mode the two tools reach only the hosts in `allowed_hosts`. The other networking choices leave the web tools unrestricted.

The fix is to set `networking` explicitly to `limited` and list the beekeeping sites in `allowed_hosts`. The list must not be empty: when `allowed_hosts` names no hosts, the web tools return no page or search result. Each listed host is also opened to the sandbox. `unrestricted` is meant only for agents that must reach hosts that cannot be listed in advance.